**An architecture firm's prototype changes address**

A design-review assistant for architects was prototyped on the Claude API with Claude Mythos 5.2. It condenses weeks of project discussion while architects keep asking questions. Production is planned for Claude Platform on AWS, and the developer expects to carry the model over.

The condensing relies on background compaction, a Messages API beta (header `compact-2026-09-04`) that produces a summary in a second request and swaps it in for the older messages. Claude Platform on AWS supports it in beta, but no Claude Mythos model appears on that platform's list. The listed models are Claude Fable 5.2, 5.1 and 5; Claude Opus 5.6, 5.5, 5, 4.8, 4.7 and 4.6; Claude Sonnet 5.6, 5.5, 5 and 4.6; and Claude Haiku 5.5. The firm can switch to one of these or stay on the Claude API, where Mythos 5.2 is listed.